A developer who wants the same image token count on Claude Haiku 4.5 and Claude Opus 5.6 can get it with modest image sizes. A 1092x1092 px picture takes 1,521 visual tokens (28×28-pixel patches) on either model, a 1000x1000 px one takes 1,296, and a 200x200 px one takes 64. No downscaling happens in these cases. The reason is that all three sizes sit inside the limits of the standard tier (1,568 px, 1,568 tokens) as well as those of the high-resolution tier (2,576 px, 4,784 tokens).